**Q: Can one Claude Code policy have both approved and banned MCP servers? An example would help.**

It can. Put `allowedMcpServers` and `deniedMcpServers` side by side:

```json
{
  "allowedMcpServers": [
    { "serverUrl": "https://mcp.sentry.dev/*" },
    { "serverCommand": ["python", "/usr/local/bin/approved-server.py"] }
  ],
  "deniedMcpServers": [
    { "serverName": "dangerous-server" },
    { "serverUrl": "https://*.untrusted.example.com/*" }
  ]
}
```

The allowlist here approves one remote URL pattern and one exact local command. The denylist blocks one server by name and any subdomain of `untrusted.example.com` over `https`. With the `serverName` entry in managed settings, a server called `dangerous-server` is blocked on its name alone. Claude Code checks the denylist first, so a denied server stays blocked even if it matches an allowlist entry.